# Decision guide: which Compliance API update type answers a Claude Code settings question

Changes to an organization's Claude Code settings appear in the Compliance API feed, `GET /v1/compliance/activities`, as entries in the `updates` array of a `ClaudeOrganizationSettingsUpdated` activity. Start from the question, then look for the matching `type`.

| Question | Update type |
|---|---|
| Did the rule on members creating personal Anthropic-hosted environments change? | `claude_code_personal_environments_disabled` |
| Did the self-hosted environments setting change? | `claude_code_self_hosted_environments_enabled` |
| Did the permission to have Claude Code watch MCP servers for events change? | `claude_code_mcp_events_enabled` |
| Did access to mobile simulators in Claude Code Desktop change? | `claude_code_desktop_mobile_simulators_enabled` |

**Environments.** The two environment types cover different settings and read in opposite directions. The personal environments setting is a block: it stops members from creating personal environments hosted by Anthropic. The self-hosted environments type is named for an enabled state. When its `previous_value` is null or missing, the organization had not set the setting, and the default of off was in force. A move from null to `true` is therefore a move from the off default to on.

**MCP events.** Choose `claude_code_mcp_events_enabled` when the question is about Claude Code reacting to MCP servers. Its setting lets members have Claude Code both watch those servers for events and act on the events.

**Simulators.** The `claude_code_desktop_mobile_simulators_enabled` setting covers two users of mobile simulators in Claude Code Desktop: members themselves, and Claude working on their behalf.

All four entry types carry an optional `previous_value` and an optional `current_value`, each a boolean or null.